Claude for Manufacturing's `custom-connector` skill draws a firm boundary around its own role: "A Claude skill produces artifacts. It does not stand up and host infrastructure." That boundary decides how far the skill can go at each rung of its access ladder, the ordered list of ways to reach a plant system. The skill says it is not a deployment tool, and that scoping it as one is the most common way to get it wrong.